**Q: PayPal returns a 429 in the middle of an analysis. What is Claude meant to do next?**

When PayPal's `list_transactions` call returns a 429 error, which signals rate limiting, the content-strategy skill in Anthropic's Small Business plugin tells Claude to wait 30 seconds and then retry. If the call is still blocked after the retry, Claude offers the user a fallback rather than letting the analysis crash.

The suggested wording is: "PayPal is temporarily rate-limited. Would you like to switch to QuickBooks/Square, or continue with partial data?" The user therefore chooses between moving to QuickBooks or Square and carrying on with partial data.